**Q: So after Claude did well in testing, Newfront switched everything over to it?**

Not everything. Anthropic's case study says that Claude's success on Newfront's test, a set of twenty difficult customer questions compiled for a benefits chatbot, convinced the insurance platform to expand Claude's role across its platform. An expanded role did not mean an exclusive one. As of the case study, Newfront keeps a flexible approach and chooses the right AI for each specific challenge. Within that mix, Claude is the one that Newfront uses for its most complex natural language needs.